Claude Cowork, according to Anthropic, has become an especially potent tool for "knowledge work" since its launch in January. Anthropic defines that term as work focused on creating and exchanging information. In its report on May 2026 usage, the company said people use Cowork for connective tasks around a role, with examples that include drafting a status update, building a slide deck and condensing reams of research into a single report.